**Q: No API key yet. Someone told me I can still test the Browser Toolset Quickstart's driver. True?**

True: the `exercise` script in the Browser Toolset Quickstart (anthropics/claude-quickstarts) needs no API key.

```bash
python exercise.py        # Python
npm run exercise          # TypeScript
```

It serves a small page on localhost, launches the driver with a policy that admits only that page, and sends the calls a model would send through the tool runner's entry point. Each `tool_result` is printed as the model would see it. Four calls are answered: `navigate`, `read_page`, a `left_click` on a `ref_N` from the read, and `get_page_text`. Two are refused with `is_error`: a `navigate` to the same page by `127.0.0.1`, and a `wait` longer than 30 seconds. The script exits non-zero if any call comes back differently.